During code review at a fitness-class booking startup, a pull request sets `max_tokens=5` for a bulk job that labels instructor feedback as positive, negative or neutral. The author reasons that a one-word answer needs almost no output room.

With Claude Haiku 5.5 (`claude-haiku-5-5`) that reasoning misses something. Claude Haiku 5.5 thinks by default, and the tokens it spends thinking count toward `max_tokens`. The limit must therefore cover the thinking as well as the single word. Anthropic's Python example for one-word classification through the Message Batches API uses `max_tokens=1024`:

```python
params = MessageCreateParamsNonStreaming(
    model="claude-haiku-5-5",
    max_tokens=1024,
    output_config={"effort": "low"},
    messages=[{"role": "user",
               "content": f"Classify as positive/negative/neutral (one word): {text}"}]
)
```

The reviewer asks for the limit to be raised to 1024 before the batch is submitted.